Test one column first, then copy it across the remaining years: that is the working order for free cash flow formulas in a discounted cash flow (DCF) spreadsheet. Two more safeguards go with it. Row numbers must be checked against the real layout before any formula is written, so references land on the right assumption rows, and each formula is tested as soon as it exists. These instructions to Claude are in the dcf-model skill of Anthropic's financial-services repository, which flags correct row references as critical.